**The Report depth line in `ncr-writeup`**

**Report depth** is a line in the `## Plant context` block that the `ncr-writeup` skill of Claude for Manufacturing follows when presenting a nonconformance report. It takes the value `summary-first` or `full`, and an absent line means `full`. With `summary-first`, a short summary of what was found, what it affects and what happens next is placed above the full document. No required field is dropped from the document below it.